Some analysis takes several steps and spans more than one data source, such as Google Analytics 4 (GA4), Search Console, Google Business Profile, Bing Webmaster Tools, PageSpeed Insights, or the SEO and product analytics tools. For multi-step work of that kind, the Claude marketplace plugin Windsor.ai for Web Analytics provides a web analytics and SEO analyst named `web-analytics-analyst`.